**`temperature`, `top_p` and `top_k` on earlier Claude API versions**

`temperature`, `top_p` and `top_k` can cause errors even on Claude API versions that precede `2026-10-21`, the version that removes them. On those earlier versions, a request returns a 400 error when it sets one of the three to a non-default value and targets Claude 4.7 or a later model. Claude Mythos Preview behaves the same way. Both the value and the model are conditions for this error.